Zero calls for help showed up in a week of logs from a board-game companion app's coding agent. The agent runs Claude Sonnet 5.5 with the advisor tool, which lets it consult a second model, and the developer hopes that new instructions will change the count.

The advisor tool documentation does suggest a system prompt for coding tasks. In Anthropic's check of September 24, 2026, it made little difference for Claude Sonnet 5.5. The check gave the model a Claude Opus 5.5 advisor and one attempt at each of 20 SWE-bench Pro coding problems. At the default effort, `high`, there were no consults with the prompt and none without it. At `xhigh`, the prompt moved the count from 3 problems to 4.

Consults appeared only at the higher effort setting, so the developer's useful test covers all four combinations: `high` and `xhigh`, each with and without the prompt.